**Briefing: the Nextflow plugin in the Claude marketplace**

The plugins section of the Claude marketplace includes a plugin named Nextflow, listed at https://claude.com/marketplace/plugins/nextflow. Two companies are named on its listing, in different roles. Seqera is credited as the maker of the plugin, in the line "Made by Seqera". Anthropic appears in the label "Anthropic verified", which the Nextflow plugin carries alongside its description.

The marketplace describes the plugin's purpose in one sentence: "Build, migrate, test, debug, and run Nextflow pipelines with Nextflow Platform, Wave, and nf-core."

That description has three parts:

- **The object of the work.** Every activity it names concerns Nextflow pipelines.
- **The activities.** There are five: building pipelines, migrating them, testing them, debugging them and running them.
- **What the work is done with.** Three names follow the word "with": Nextflow Platform, Wave and nf-core.

The word "Nextflow" therefore appears on the listing in three ways. It is the name of the plugin, it identifies the kind of pipeline that the plugin works on, and it is part of the name Nextflow Platform, the first of the three things that Seqera's plugin is described as working with.